**Shell command sandbox**, under **Advanced settings** in the **Claude Code** section of the Claude for Government Config page, can be set to **Off** for members working in container-based Linux environments such as cloud development workspaces, where the sandbox can fail to start and commands can fail with a `bwrap` error. Set it at a level like a directory group. **Off** reaches Code sessions where the organization's Claude Code settings do, covers those members on every device and in the Claude Code command-line tool, and leaves commands under the user's permission mode, unconfined by **Allowed network hosts** or **Allowed workspace folders**.